Streamed replies from a self-hosted agent are cutting off partway, and Ingrid, a backend developer, needs to know which file to open first.

Her code is based on the Kubernetes hosting example for the Claude Agent SDK in Anthropic's claude-cookbooks repository. Its `gateway/` directory, for the service that sits in front of the agent pods, splits the work across three Python files. `main.py` is the FastAPI app that routes requests and reaps idle sessions' pods. `k8s.py` handles pod lifecycle and the standby pool of warm pods. `proxy.py` is the SSE relay, which passes along the agent's event stream, so it is the natural place for Ingrid to begin. The directory also has its own `requirements.txt` and `Dockerfile`.

If she suspects the outbound path from the agent to the Anthropic API instead, the `egress-proxy/` directory is small: it holds an `nginx.conf` and a `Dockerfile`.